**The Google Drive changes feed**

A program that mirrors Google Drive content needs a way to learn what has been modified since it last looked. One approach is to list the files again on every run. The Google Drive API v3 endpoint reference in the google-drive plugin of the anthropics/claude-tag-plugins repository recommends the changes feed for this job. It describes the feed as a cursor-based log of every modification visible to the user, and calls it "the right way to sync incrementally instead of re-listing."

A cursor here is a token that marks a position in the log. A client that has never synced holds no cursor, so it asks for one with `GET /changes/startPageToken`, which returns the initial cursor. That endpoint accepts two parameters, `driveId` and `supportsAllDrives`.

Changes are then read from `GET /changes`, and each response carries one of two tokens. A `nextPageToken` means that more pages remain to be read. A `newStartPageToken` means that the client has caught up. The client should store the `newStartPageToken` value, because it is the cursor for the next sync.

The feed also has a push option. `POST /changes/watch` sets up push notifications for the changes feed. The three endpoints therefore have separate jobs: `GET /changes/startPageToken` supplies the first position, `GET /changes` reads forward from a position, and `POST /changes/watch` arranges notifications. All of these paths are relative to `https://www.googleapis.com/drive/v3/`.